matter-workspace is a command, backed by a skill of the same name, that manages matter workspaces at the practice level in Anthropic's Claude for Legal. The commercial-legal, corporate-legal and employment-legal plugins each include it, prefixed with the plugin's own name:

```
/commercial-legal:matter-workspace
/corporate-legal:matter-workspace
/employment-legal:matter-workspace
```

All three are described in the same way, as practice-level management of matter workspaces.